**Q: Got `subtype=error_max_structured_output_retries` from the scheduled repo reviewer. Is my saved session corrupted?**

No, this error isn't a session problem. In the Claude Cookbook's `scheduled_review.py`, built on the Python Claude Agent SDK, each review returns a structured reply that is validated against a schema. The line

```
REVIEW-RUN-INCOMPLETE ... subtype=error_max_structured_output_retries
```

comes with exit code 1 and has two possible causes. Either the reply repeatedly failed schema validation, or a model fallback retracted a completed reply when no retry was left to replace it.

Since neither cause involves the session, the script keeps its session file, `.last_review_session`, and you won't see it cleared for this error. The line still deserves an alert, because that cycle did not produce a completed review.